**Making Claude Haiku 5.5 call the weather tool and no other**

An app that offers Claude Haiku 5.5 several tools through the Claude Messages API sometimes needs a particular request to run the weather lookup. Claude Haiku 5.5 accepts forced calls, so the request can name the tool in `tool_choice` with the type `tool`:

```json
{ "tool_choice": { "type": "tool", "name": "get_weather" } }
```

Not every model allows this: Claude Opus 5.6, for example, returns a 400 error. No model allows it under manual extended thinking, which is `thinking: {"type": "enabled"}`.